**Q: Wasn't Claude Opus 4.5 basically just a coding upgrade?**

Coding was only one of three areas called out. At its launch on November 24, 2025, Anthropic described step-change improvements in vision, coding, and computer use for Claude Opus 4.5.

The model was presented as Anthropic's most intelligent one at that date, combining maximum capability with practical performance. Its intended uses were complex specialized tasks, professional software engineering, and advanced agents. Price was part of the announcement too: Opus 4.5 came at a more accessible price point than previous Opus models.